**`watchPaths` and seeding the FileChanged watcher**

`watchPaths` is an array of absolute paths that a Claude Code hook returns to update the `FileChanged` watch list dynamically, which covers files you can't name up front. Claude Code starts its file watcher only when something names a file to watch, so the list needs a seed. Provide either a `FileChanged` group whose matcher names at least one file, or a `SessionStart` or `CwdChanged` hook that returns `watchPaths`. For instance, a `CwdChanged` hook can output:

```json
{
  "watchPaths": ["/Users/my-project/.envrc"]
}
```